**A vetted server can still be a bad server**

Priya, a freelance backend developer, checks the publisher and pins the version before she installs any local Model Context Protocol (MCP) server. She still worries that one bad package will slip past her review and find the SSH keys on her laptop.

The measure that covers this gap is process isolation, the single highest-leverage mitigation for MCP servers run on your own machine. A local server is an ordinary process with her account's access, and the protocol supplies no sandbox around it. Isolation changes "this server can read my SSH keys" into "this server can read an empty directory". It keeps protecting her even when provenance checks, meaning the checks on who published a package and what it contains, fail. Priya's starting point is to run each third-party server in a container, mounting only the directory it works on.